**Budgeting for stored prompt text**

A finance analyst, Ingrid, is forecasting next quarter's Claude API spend for her company's tutoring app. The engineers say they will start reusing the long lesson instructions between calls, and she needs to know which multipliers belong in her spreadsheet.

The feature is prompt caching, which stores an already-processed prompt prefix on the server side for a limited time. It has two kinds of charge. Writing tokens to the cache costs 1.25× the normal input rate for a five-minute cache, or 2× for a one-hour cache. Reading those tokens on later calls costs only a fraction of the input rate, provided the prefix has not changed. That fraction differs by model: it was 0.1× on the models used in the Claude Cookbook's August 9, 2026 cost optimization guide and is lower on some newer models. Ingrid therefore enters the read rate separately for each model the app uses.